**Briefing for partners: reading a memo from the deal-screening skill**

Partners at a fund that uses the `deal-screening` skill, part of the private-equity plugin in Anthropic's anthropics/financial-services repository, receive its result as a one-page screening memo. The skill specifies that the memo be fit to share with partners or to use for an IC (investment committee) quick screen.

The quick assessment that precedes the memo in the workflow has these elements:

- **Verdict.** The options are Pass, Further Diligence and Hard Pass.
- **Bull case.** Two or three bullets explain why the deal could be a good one.
- **Bear case.** Two or three bullets set out the key risks and concerns.
- **Key questions.** These are the points that would have to be answered on a first call.

Readers should keep in mind the pace the skill is designed for. It states that screening a deal should be a matter of minutes rather than hours.

Candor is also written into the instructions. Claude is told to state red flags directly instead of burying concerns, and to say so explicitly if a deal's financials look inconsistent or incomplete.

The repository's README adds that its agents do not make investment recommendations. Their output is draft analyst work product for a qualified professional to review, and users are responsible for verifying it.